# Pre-release checklist: message order for Claude API tool results

Run through these checks on any code that builds the `user` message answering Claude's `tool_use` blocks (requests for your code to run a tool) with `tool_result` blocks (the outcomes).

- [ ] **Nothing is inserted between call and answer.** The `user` message with the results comes straight after the `assistant` message with the calls. Progress notes or a newly typed user message cannot go in that gap. If the API reports "tool_use ids were found without tool_result blocks immediately after", inspect how the results are formatted.

- [ ] **Async calls still get an immediate first answer.** A slow custom tool can be answered before it finishes by using the optional `status` field on `tool_result`. The adjacency rule covers that first block. The later block with the real result travels in a later message.

- [ ] **Results lead the content array.** This array draws a 400 error because its text comes first:

```json
[
  { "type": "text", "text": "Here are the results:" },
  { "type": "tool_result", "tool_use_id": "toolu_01" }
]
```

- [ ] **Trailing text is added only when it is allowed.** Text placed after all `tool_result` blocks is valid when the assistant turn called client tools alone.

- [ ] **Pending server tools suppress all text.** A server tool is one that Claude runs internally. If the same assistant turn called one and its result block has not arrived, send `tool_result` blocks and nothing else. Text after them ends the turn early, and for a server tool that Claude called directly, the request fails with a 400 error that names the unresolved tool.